Before each release of an open-source library, its maintainer's single agent scans forty modules one after another, audits security, rewrites the docs, and stalls on the occasional hard design question. Would several agents do better?

Multiagent coordination in Claude Managed Agents (beta) suits complex tasks that span a variety of surfaces, or that break into well-scoped tasks serving one overall goal. Release preparation qualifies, and three patterns that work well map onto it.

Parallelization fans independent subtasks out at once, so the modules are analyzed simultaneously and the lead agent synthesizes the results. Specialization routes work to agents with domain-focused system prompts and tools, here a security agent and a documentation agent, in place of one agent loaded with every capability. Escalation sends a subset of complex subtasks to a more capable agent, or to an advisor model consulted for guidance. Advisor models are not available on Amazon Bedrock.